A platform engineer runs nightly jobs through the TypeScript Claude Agent SDK. Some jobs exit before doing any work, others are slow to begin, and his logs explain neither case.

Version 0.3.274 of the SDK addressed both for hosts that use the stream-json format. It added `startup_failure_reason` to the error result that a stream-json run writes before exiting on a known startup failure, so he can log that field rather than guess. Version 0.3.285 later added `provider_not_allowed` as one of its values.

For the slow starts, version 0.3.274 added `CLAUDE_CODE_EMIT_STARTUP_TIMING=1`. With it set, the session's first `system/init` message carries `startup_timing`, a per-phase breakdown of startup that cloud sessions already emitted. He reads it from the first `system/init`, since that is the message that carries it.